Platforms offering Claude Fable 5.2, with the identifier each uses:

- Claude API (all customers): `claude-fable-5-2`
- Claude Platform on AWS: `claude-fable-5-2`
- Claude Models on Google Cloud, Anthropic managed and Google managed: `claude-fable-5-2`
- Claude in Microsoft Foundry: `claude-fable-5-2`
- Amazon Bedrock: an inference profile ID, such as `global.anthropic.claude-fable-5-2`, on the `bedrock-runtime` endpoint only

Amazon Bedrock is the exception, since every other platform in the list shares one model ID.